**Keeping hook-approved Bash commands in the Claude Code sandbox**

An admin whose Enterprise Admin Console hook approves Bash commands has two ways to get those commands sandboxed: use the computer's managed settings, or enter hosts in **Allowed egress hosts** and leave out any `*` entry. Adding `sandbox.enabled` to the JSON on the console's **Claude Code** page won't do it. Three gaps remain whichever method is chosen. On native Windows the approved command runs unsandboxed, and the same is true anywhere the sandbox is unable to start. A command that the developer has excluded from the sandbox escapes it too.